A public library's chat assistant searches partner catalogs for rare books, which takes minutes. Claude has paused for the outcome, the search has now finished, and the developer's draft code plans two requests: one to end the pause and another to hand over the findings.

One request does both. With async tools on the Claude Messages API, the search call was first answered with `status: "running"`, and Claude then called the declared `wait` tool. The next `user` message holds an ordinary `tool_result` for the wait call plus the late result, which uses the search call's `tool_use_id`. These are the message's two blocks:

```json
[
  { "type": "tool_result", "tool_use_id": "toolu_02", "content": "A result arrived." },
  { "type": "tool_result", "tool_use_id": "toolu_01", "content": "Job 8: two partner libraries hold a copy." }
]
```

`A result arrived.` is Anthropic's recommended wording, and the API doesn't check it. The wait answer can't be a running result.